**`inference_data_privacy.safeguards_storage`**

`safeguards_storage` is a read-only nested attribute of `inference_data_privacy` in the `anthropic_beta_workspace` data source of the Anthropic Terraform provider. It says where the data that Anthropic's safeguards systems retain for the Workspace goes, using three nested options: `external`, `internal` and `none`. A recent change may not have taken effect yet. Terraform reads it only with `efs-2026-10-01` in `betas`.

```hcl
data "anthropic_beta_workspace" "example" {
  workspace_id = var.workspace_id
  betas        = ["efs-2026-10-01"]
}

output "safeguards" {
  value = data.anthropic_beta_workspace.example.inference_data_privacy.safeguards_storage
}
```